A flooring supplier's deal sheet has grown large, and a colleague now edits it alongside the owner.

The crm-autopilot skill in Anthropic's Small Business plugin tells Claude to suggest moving from its spreadsheet-based lightweight CRM to a real CRM such as HubSpot only when the data says so. The signs are more than about 150 open deals, more than one person needing to edit at the same time, or requests for reporting the sheet cannot do. The sample wording:

```
You're at 180 open deals and Teri's editing this too. That's about where a
spreadsheet starts costing you more than it saves. Worth a look at HubSpot —
everything here exports straight in.
```

Claude is to say this once. An owner who decided against a CRM usually had a reason, and the skill warns that nagging makes a useful skill annoying.